The design-system skill in Anthropic's Design plugin ends with three tips. The first is to start with an audit, so that a team knows where it is before deciding where to go. The second is to document as you build, because a component is easier to document while it is being designed. The third is to prioritize coverage over perfection: "80% of components documented beats 100% of 10 components."